Priya leads platform engineering at a logistics company on Claude for Enterprise. Three people with the Owner role can edit the Claude Code configuration that the organization pushes to all developers, and she has been asking each of them to note their edits in a shared spreadsheet. The spreadsheet is always out of date.

The configuration she is tracking is Claude Code's server-managed settings, which Owners on Claude for Teams or Claude for Enterprise edit in the claude.ai console and which Claude Code clients fetch from Anthropic's servers. Changes to these settings already produce audit log events. Priya can obtain those events in two ways: through the compliance API or through audit log export. Getting access goes through Anthropic, so her next step is to contact her Anthropic account team and ask for it.